Guidance on ThoughtSpot development in the Claude marketplace is split three ways: the Visual Embed SDK is handled by `get-visual-embed-sdk-reference`, the REST API v2 by `get-rest-api-reference`, and general developer documentation by `get-developer-docs-reference`. All three come together with a connector named Spottercode, which connects to spottercode.thoughtspot.app, in a single plugin called ThoughtSpot Spottercode.